**Artifacts and directive users in the AI Fluency Index**

Artifacts, in Anthropic's AI Fluency Index (February 2026), include code, documents, interactive tools and other outputs. They were involved in 12.3% of the Claude.ai conversations studied, and users in those conversations were more directive. Compared with non-artifact conversations, users were more likely to clarify their goal (+14.7 percentage points), specify a format (+14.5), provide examples (+13.4) and iterate (+9.7).